**Customer-managed encryption keys (CMEK) and the move from standalone Claude Design**

Customer-managed encryption keys (CMEK) don't prevent an organization from moving work out of standalone Claude Design (claude.ai/design). Such an organization can move individual projects, lists of projects, design systems, or everything at once. The standalone site has no CMEK support, so data held there might not be encrypted under the organization's key. After a project moves to Claude and becomes an artifact, CMEK covers it just as it covers artifacts created in Claude.